A chess coaching app already holds its conversations on message threads. Deep engine analysis of a game takes minutes, so the developer adds async tools on the Messages API: the app answers the analysis call with `status: "running"` and sends the evaluation in a later `tool_result` block. Having read that async tools add no storage, she guesses that the unfinished analysis calls sit outside whatever the thread retains.

That guess is wrong. The statement about no added storage holds only without a message thread. A message thread isn't eligible for zero data retention (ZDR), and its own retention applies to the whole conversation. Running calls, meaning calls whose final result isn't yet in `messages`, are included.

Async tools themselves are ZDR eligible, with restrictions for Covered Models, but using them on a thread doesn't change how that thread is retained.